**Q: If `fetch.py` contains my account email and a User-Agent, I'd expect `git add fetch.py` to still work under Claude Code's privacy mod. Does it?**

Yes. Before searching a line for scripts to check, the mod takes git commands out: from a first word `git`, after any `VAR=value` assignments, to the next `&`, `|`, `;` or newline, with whole quotes and a heredoc to its closing word. Neither `git add fetch.py` nor a multi-line commit message naming it is refused for what the script holds. A gh command is taken out the same way, so a pull request body may name a script. A heredoc that isn't git's, such as `bash <<EOF`, stays searched. Other spellings of git, including `"git"`, `(git`, `env X=1 git` and `git.exe`, are read like any other line.